**What directory and custom connectors share**

Directory connectors (MCP servers listed in Anthropic's directory after review) and custom connectors (MCP servers added to Claude by URL) run on the same MCP infrastructure, with the same transport and authentication. Their differences lie in review, discoverability, distribution and some features, such as file transfers. The runtime is the same with one caveat: a developer should plan for the views of an MCP App to lose some device features when the server is used as a custom connector.